# Decision guide: does SEP-2596 ask anything of you?

SEP-2596, created on 2026-04-17 and Final, governs how features of the Model Context Protocol (MCP) core specification are retired. Your duties depend on your role.

**You want a feature retired. Does it meet a criterion?** One of three is sufficient: supersession by a feature covering the same use cases; a security, privacy, or interoperability risk with no in-place mitigation; or negligible adoption relative to maintenance cost, as shown by ecosystem telemetry or SDK maintainer consensus. With none of these, the policy gives no basis for the proposal.

**It qualifies. Can you skip the SEP?** No, because deprecation counts as a specification change. The deprecation SEP MUST contain four things: the feature's name with links to the prose and, where applicable, `schema.ts`; the rationale measured against the criteria; a migration path or an explicit statement that none is required; and the minimum deprecation window, the months the feature stays Deprecated before it is eligible for removal.

**You maintain an SDK. Is it Tier 1 under SEP-1730?** If so, watch for the deprecating revision to be released as Current. Your next release after that MUST flag the corresponding API with the language's native mechanism, for example:

| Language | Mechanism |
| - | - |
| Java | `@Deprecated` |
| .NET | `[Obsolete]` |
| TypeScript | `@deprecated` JSDoc |
| Go | `Deprecated:` doc convention |

Reference the deprecation SEP and the earliest removal date if the mechanism allows it.

**What happens if your Tier 1 SDK does not comply?** Surfacing Deprecated features is a conformance criterion for the tier. An SDK that persistently fails to do so falls under the Tier Relegation Process in SEP-1730.